Consent, contract, legitimate interest, legal obligation, vital interest and public task are the six possible grounds, and every processing activity needs one of them identified and documented. Alongside that duty runs the obligation to keep Article 30 records of processing activities. These are the lawful basis and records-of-processing obligations of the General Data Protection Regulation (GDPR) as described by `compliance-check`, a skill in the legal plugin of Anthropic's knowledge-work-plugins repository.